**Does `fallback_has_prefill_claim: false` mean my token is useless?**

I force a tool with `tool_choice` on the beta Messages API, got refused, and the flag is `false`. I figured that kills the credit.

**Answer:** The value `false` only rules out the retry form that appends an `assistant` message. Resend the original body unchanged with `fallback_credit_token`, the code that refunds the cache-miss cost on the fallback model. You see `false` when there is no continuable partial content, or when the request uses `output_format` or a `tool_choice` that forces tool use. There is one exception. If such an `output_format` or forced-`tool_choice` request was refused after server tools (MCP connector tools included) had already executed, the token may not be redeemable either way. On a 400 saying it must be redeemed by continuing the partial response, discard the token and retry without it.